A developer at a construction firm is linking Claude to private project-scheduling tools. He has created the tunnel, copied its token and started the containers, yet nothing arrives from Anthropic. He had postponed the certificate step, intending to test first and add it afterward.

That order cannot work with MCP tunnels on Claude Platform, a research preview on the Claude API for reaching private Model Context Protocol (MCP) servers. Anthropic does not connect to a tunnel until a certificate authority (CA) certificate has been registered for it. This rule means payloads are always encrypted while crossing Cloudflare's network, which carries the tunnel transport. Since he is using manual authentication, the fix is to register a CA in the Claude Console and supply a server certificate signed by it. With programmatic access through Workload Identity Federation, the tunnel stack generates and registers the CA certificate automatically.